# One limit, two deletion triggers

Two separate questions govern how long Sealed Safety Data lasts under Enterprise Frontier Safeguards (EFS), which is in beta. The first is the length of the retention period. The second is the event that causes a stored object to be deleted. Sealed Safety Data consists of prompts, responses, and model reasoning, encrypted in Anthropic's format and written to a bucket that the customer owns.

The first question has a single answer. Whether a workspace runs on Claude Platform, Claude Platform on AWS, or Claude Models on Google Cloud (Anthropic managed), the retention period lasts up to 28 days after the request is sent.

The second question depends on the type of bucket.

| | Google Cloud Storage | Amazon S3 on Claude Platform |
| --- | --- | --- |
| What deletes the object | The bucket's own lifecycle rules | Anthropic |
| Trigger | The object is 28 days old | Everything in the object is past the retention period |
| Qualification | Permanent removal comes at least a day after deletion | Old versions and some objects stay longer |

A Cloud Storage bucket looks at the object itself. Its lifecycle rules delete each object of Sealed Safety Data after that object is 28 days old.

With Amazon S3 on Claude Platform, the test concerns what the object holds. Anthropic handles each object individually and deletes it once all of its contents have outlived the retention period of up to 28 days. Old versions and some objects remain beyond that point, so an older item in such a bucket can be one of these exceptions.